**Our cloud bill keeps creeping up and I suspect we've reserved more capacity than we use. Can the Control Plane plugin help me find where?**

Finding that gap is one of the things the Control Plane plugin's listing on the Claude marketplace describes. The plugin compares the CPU and memory that workloads use against the CPU and memory reserved for them. A workload with more reserved than it uses is over-provisioned, and the listing presents this comparison as the way to find the over-provisioned workloads inflating your cloud bill. CPU and memory are the two resources it names for the comparison.